**Q: Why put a permission policy in `default_config` when it also disables everything? Looks redundant. (Claude Managed Agents, Python)**

The two fields do different jobs in Claude Managed Agents (beta):

```python
{
    "type": "agent_toolset_20260401",
    "default_config": {
        "enabled": False,
        "permission_policy": {"type": "always_ask"},
    },
    "configs": [
        {
            "name": "web_fetch",
            "enabled": True,
            "allowed_domains": ["help.example.com"],
            "permission_policy": {"type": "auto"},
        },
    ],
}
```

`"enabled": False` switches all built-in tools off. The `always_ask` default matters later: if someone enables a tool without giving it a policy, that tool uses `always_ask`, which holds calls for approval. The toolset's own default is `always_allow`, which runs every call without approval.

Each `configs` entry turns on one tool with its own settings. Here `web_fetch` is limited to `help.example.com` and uses `auto`, which lets the server allow, deny or pause a call.